A cardiologist planning her first drug trial knows what she hopes to show but not how to phrase it formally. She may want to prove the new drug differs from the control, or only that it is not inferior. The clinical-trial-protocol skill in Anthropic's anthropics/healthcare repository handles this in Section 9.1 (Statistical Hypotheses).

The protocol states a null hypothesis (H0), typically "There is no difference between [intervention] and [control] in [primary endpoint]". It then states an alternative hypothesis (Ha or H1). For a superiority trial this is typically "There is a difference between [intervention] and [control] in [primary endpoint]", and for a non-inferiority trial it is "[Intervention] is non-inferior to [control]". The protocol also says whether testing is one-sided or two-sided. Superiority testing is typically two-sided with alpha 0.05, while non-inferiority testing is typically one-sided with alpha 0.025.